**Leftover checkouts from delegated work**

On a data engineer's workstation, extra checkouts of the pipeline repository have appeared. Kofi never made them by hand. They came from Claude Code subagents, the helpers that Claude delegates work to, and from his background sessions. He is halfway through writing a weekly script to delete them.

He rarely needs such a script. These checkouts are worktrees, and Claude Code can automatically remove subagent and background-session worktrees that get left behind. Two conditions must both hold: the worktree is older than `cleanupPeriodDays`, and it holds no work. A recent worktree, or one with work still in it, doesn't meet that rule.

The case Kofi does handle himself is a `claude -p --worktree` run, which exits without asking. He removes those worktrees with `git worktree remove <path>`.